Which systems supplied the numbers, as of what dates, and do the account and asset-class subtotals reconcile to the household total? A drift analysis answers these questions near the top, naming any subtotal that fails to tie and the size of the gap, and noting whether fund lookthrough was used. Further lines appear only when relevant: the saved portfolio behind the analytics, positions proxied or excluded at the advisor's direction along with their values, and earlier figures replaced, with the reason. Together these lines belong to the Data Note of the drift-analysis template in the portfolio-rebalance-review skill of Claude for Financial Advisors, Anthropic's plugin.